A consumer-technology columnist, Ilse, is drafting a piece about Claude Free and has written that Claude "always knows your city." Her editor asks her to check whether that is accurate.

The sentence merges two separate uses with different levels of detail. In Claude's consumer products, such as Free, Pro and Max, the optional use supports product features like web search: Claude may use the IP address to determine a location at the city/region level, and users can disable this from the privacy dashboard. The mandatory use supports platform security and anti-abuse: Anthropic infers a location at the country/region level, drawing on the IP address and other signals, and this cannot be toggled off.

Ilse's corrected line should say that the city/region estimate is optional, while the always-on inference works at the country/region level.